**Q: My manager asked how we'll know whether our Claude support prompt is any good before customers see it. What should I propose?**

A: Propose a small test app plus evaluations. Anthropic's customer support agent guide points out that it is hard to know how well a prompt works without deploying it in a test production setting and running evaluations, so reading it over is not enough.

The app that the guide builds for this has three ingredients: the prompt, the Anthropic SDK for calling Claude, and Streamlit, a Python framework, for the chat interface. A `ChatBot` class in `chatbot.py` wraps the SDK interactions, and `app.py` holds the interface, started with:

```bash
streamlit run app.py
```

To judge readiness, evaluate the chatbot systematically with both quantitative and qualitative methods, measured against the success criteria you defined.